A travel-booking company is testing two drafts of the instructions for its itinerary assistant. The developer wants to know how many tokens the longer draft adds. She submitted the first draft for measurement, then went looking for a way to have the Claude API compare the second against it.

The `count_tokens` endpoint (`POST /v1/messages/count_tokens`) is stateless: each call stands alone and carries nothing over from the previous one. The difference is found by counting each version separately and subtracting. In the Anthropic Python SDK:

```python
from anthropic import Anthropic

client = Anthropic()
def count(text: str) -> int:
    return client.messages.count_tokens(
        model="claude-opus-5-6",
        messages=[{"role": "user", "content": text}],
    ).input_tokens

print(count(open("draft_b.txt").read()) - count(open("draft_a.txt").read()))
```

Both calls use the same model ID, the one that runs the assistant.